**Pairing session transcript: trimming latency on Claude Sonnet 5.5**

**Ines:** Our autocomplete helper calls Claude Sonnet 5.5 on the Claude API, and I never asked it to think. Why does it?

**Tom:** Adaptive thinking is on by default for Claude Sonnet 5.5. The model judges for itself how much to think, and the effort parameter steers that judgment.

**Ines:** I haven't set effort either.

**Tom:** Then the default applies, which is `high` for Claude Sonnet 5.5, the same as Claude Fable 5.2. Claude Sonnet 5.6, Claude Opus 5.6 and Claude Haiku 5.5 start at `medium`. Effort controls thinking depth, latency and cost, so pick a level for this workload.

**Ines:** Could I set the thinking type to `"disabled"`?

**Tom:** Claude Sonnet 5.5 answers that with a 400 error. Up-front thinking is turned off with the lowest setting:

```
thinking: {type: "between_tools"}
```

Send it at `high` effort or below.

**Ines:** What about a small `budget_tokens` value?

**Tom:** That belongs to extended thinking, the manual mode on earlier models. It's a separate mechanism from adaptive thinking.

**Ines:** I also wanted to lower `temperature`.

**Tom:** Leave it out. Setting `temperature`, `top_p` or `top_k` on Claude Sonnet 5.5 returns a 400 as well.

**Ines:** Is thinking listed the same way for every model in the lineup?

**Tom:** No. Claude Sonnet 5.6, Claude Opus 5.6 and Claude Fable 5.2 are adaptive with thinking always on. Claude Haiku 5.5 and Claude Sonnet 5.5 are adaptive but don't carry that always-on label.